Keeping a permanent credential in a CI system means someone has to create it, rotate it, and worry about it leaking. The Claude API offers an authentication path with none of those static secrets. The job or service obtains a short-lived OpenID Connect token from an identity provider the company already runs, such as Google Cloud, AWS IAM, or another issuer that complies with the OIDC standard, and uses it to establish its identity. The feature is called Workload Identity Federation (WIF). It limits harm from leaks but should be paired with the provider's own controls.